**Q: I heard Spring.new customers are finishing in an hour or two what used to take a small team months. Is that what's been reported?**

Yes, that matches the reported result. In Anthropic's customer story, organizations using Spring.new report time savings on internal tool development: projects that previously required three-person teams working two months are now completed by business users in 1-2 hours. The comparison covers both the time taken and who does the work, since business users now complete these projects. Spring.new lets those users build custom applications through natural language prompts, using Claude on Google Cloud's Vertex AI.